**Checking appointment slots in a clinic's calendar**

The scheduling assistant for a veterinary practice has to look up open slots, and only the practice's own backend knows them. No built-in tool answers that question.

Claude Managed Agents (beta) supports custom, user-defined tools for cases like this. Claude emits a structured request, the application runs the operation separately, and it returns the result so Claude can continue the task. Claude does not run a custom tool itself. In Python:

```python
agent = client.beta.agents.create(
    name="Scheduling Agent",
    model="claude-opus-5-6",
    tools=[
        {
            "type": "custom",
            "name": "get_open_slots",
            "description": "Get open appointment slots for a date",
            "input_schema": {
                "type": "object",
                "properties": {
                    "date": {"type": "string", "description": "Date to check"},
                },
                "required": ["date"],
            },
        },
    ],
)
```

If the calendar were already exposed through an MCP server, the MCP connector would be used instead of a custom tool.